**My agent calls an MCP server that returns a lot of output. Can Managed Agents live previews stream that result to the screen bit by bit?**

They can't. Live previews in Claude Managed Agents are text only: the `event_delta` events carry assistant text that the model is generating, on the thread your connection is reading. Tool use, tool results and MCP results are never previewed.

The `event_deltas[]` opt-in reflects this, since it accepts just `agent.message` and `agent.thinking` and returns a 400 for any other value. Of those two, only `agent.message` produces text deltas. For `agent.thinking` you get a lone `event_start` as a signal that thinking has begun, with no content. Plan your interface so that incremental rendering applies to the assistant's written reply, not to tool or MCP activity.